Fatima administers the Claude organization for a university research lab. She tries to retire the identity of a data-processing bot, using a valid token with the `org:admin` scope, and gets HTTP 400 back.

One known cause is a rule that still points at the bot. The bot's identity is a service account, and its authorization lives on the federation rules that reference it. Archive Service Account, in the Claude API's beta organization endpoints, rejects the request with 400 if any live (non-archived) federation rule still targets the service account. Issuer archival behaves the same way.

Fatima has two remedies for each live rule. She can archive the rule, or she can change its target to another service account. Once no live rule targets the bot's account, she sends `POST /v1/organizations/service_accounts/{service_account_id}/archive` again. Rules that are already archived do not block the call.